Agent tokens from the agent identity feature of a self-hosted Claude Managed Agents server leave out `actor_sub` and `actor_iss` when two things hold. The issuer's `subject_claim` points to a claim that is neither `sub` nor `oid`, and `stable_subject` is still at its default of `false`. Change it to `true` only when your provider keeps each person's value fixed and never reassigns it, because the server takes your word without verifying.

```yaml
# fields of an auth.issuers entry
subject_claim: employee_id
stable_subject: true
```